Even with explicit instructions to avoid certain patterns, the model can default to other common choices, such as Space Grotesk for typography, Anthropic's authors wrote of Claude on November 12, 2025. They described this as converging to a different local maximum. Their countermeasure was a final passage telling Claude to alternate between light and dark themes, change fonts and aesthetics, and "think outside the box." That passage ends the `<frontend_aesthetics>` prompt in the article "Improving frontend design through Skills."